Aisha was mentored by longer-standing Model Context Protocol (MCP) contributors and now wonders how anyone would tell whether that kind of encouragement is working across the project, beyond anecdotes like hers.

The MCP Governance Working Group, which encourages mentorship as a culture and stewards movement across the tiers of the contributor ladder, sets a number for it. Among its twelve-month success criteria, dated by 2027 Q4 on the assumption of charter approval in November 2026, the onboarding and mentorship culture must have produced at least 3 tier-promotion mentions citing the group's work. The same twelve-month list requires a second "State of MCP Community" post to be published, following the first post that is targeted for 2027-05-31. Aisha can judge progress by those two markers. She should not expect a formal pairings program, which the v0.1 charter does not include.